A memory store that already exists on Amazon Bedrock can be brought into Terraform using its ID. The Anthropic Terraform provider needs two pieces for this: the address of an `anthropic_beta_bedrock_memory_store` resource, where `<label>` is that resource's label, and the store's ID, which replaces `<memory_store_id>`. Both are passed to the `terraform import` command, address first.

```shell
terraform import anthropic_beta_bedrock_memory_store.<label> '<memory_store_id>'
```